**Does all billing stop when a new operator takes over?**

*We're planning to select a different service account as operator for our Claude Linked billing app. Which requests survive that?*

It depends on the credential. Linked billing is in beta, and the operator service account is the non-human account that bills your linked customers.

Two kinds of request stop billing customers shortly after the change: those sent with a customer's access token that you already hold, and those made as the earlier service account.

Requests made as the new operator service account can still bill your linked customers. The exception is an app where you turned off operator-only authentication. With that off, only customers' own access tokens can bill, so the new account's own credential won't cover them.